Placing the schema of every connected MCP tool in the context window is one way for a session to know its tools. Claude Desktop on 3P, the third-party deployment of the app, can instead fetch those schemas only when they are needed, and this behavior is called MCP tool search. An administrator preparing an LLM gateway should check that it accepts experimental headers and fields, because sessions send them to the gateway or provider whenever the feature is active. Some deployment types start with it switched off.